Elena uses one Claude Code account for her employer's projects and another for weekend game development, both on the same Mac. She renames folders by hand whenever she switches and has lost track of which history belongs where.

Giving each account its own configuration directory lets them run side by side. Claude Code stores all settings, session history, and plugins under one directory, `~/.claude` by default, and the environment variable `CLAUDE_CONFIG_DIR` overrides that location. A shell alias makes the second directory easy to reach:

```bash
alias claude-work='CLAUDE_CONFIG_DIR=~/.claude-work claude'
```

Typing `claude-work` now starts Claude Code with `~/.claude-work`, while plain `claude` keeps using `~/.claude`. Elena cannot make the switch per repository through project or local settings, because the variable is ignored there. It works from the shell, user settings, or managed settings, and inside a settings file it needs an absolute path.